**Q: Claude Messages API: how do I tell in code that a 429 is the spending limit and not ordinary throttling?**

Read `error.details.error_code` in the error response. On the Messages API, its value is `enforced_spend_limit_reached` when the 429 was caused by reaching your usage tier's monthly spend cap. The status code alone can't separate the cases, because a 429 `rate_limit_error` also covers going over requests or tokens per minute.

In Python, with `body` holding the parsed JSON error response:

```python
details = body["error"].get("details") or {}
spend_capped = details.get("error_code") == "enforced_spend_limit_reached"
```

When `spend_capped` is true, skip the retry. That response has no `retry-after` header, and further attempts fail until access resumes.